A hotel manager replies angrily to a canned support message from a review-response tool. The message told her to raise her cap for the app, but she is nowhere near it, and drafts are still blocked.

The tool bills hotels through Linked billing, a beta on the Claude API that charges a customer's own Claude organization, and its support macro assumed a single cause for `linked_organization_spend_limit_reached`. That refusal code covers three situations:

- The hotel's spend through your app has reached the hotel's cap.
- The hotel's organization has reached its own monthly spend limit.
- No credit on the hotel's account can pay for the request.

When `/v1/messages` returns this value in `error.details.error_code`, the message shown to the customer should list all three things to check. The refused request isn't charged to you as a fallback.